The `api_url` field, returned in Zoom OAuth token responses, indicates the user's region. The `build-zoom-rest-api-app` skill, part of the partner-built Zoom plugin in anthropics/knowledge-work-plugins, advises using Zoom's regional base URLs, such as `https://api-eu.zoom.us/v2` for the European Union, for data residency compliance. It adds a note that the global URL `https://api.zoom.us` can always be used, regardless of the value that `api_url` holds.